`BetaClaudeCodeRBACGroupManagedSettings` is the object returned by the Claude API's Get RBAC Group Claude Code Managed Settings endpoint, part of the beta Claude Code Managed Settings API for Claude Enterprise organizations only. It has six fields: `type`, `created_at`, `rbac_group_id`, `rbac_group_status`, `settings` and `updated_at`. The value of `type` is always `claude_code_rbac_group_managed_settings`. A `200` response looks like this:

```json
{
  "created_at": "2019-12-27T18:11:19.117Z",
  "rbac_group_id": "rbac_group_012rppKaSVsmTo6NqRDXQXNF",
  "rbac_group_status": {
    "type": "active"
  },
  "settings": {
    "foo": "bar"
  },
  "type": "claude_code_rbac_group_managed_settings",
  "updated_at": "2019-12-27T18:11:19.117Z"
}
```